An IT administrator at a logistics company has been emailing developers a text file of incident-handling steps and asking each person to copy it into their Claude Code setup. Half of them never do, and new hires don't know that it exists.

Claude Code's enterprise skill location removes the copying. A skill is a folder with a `SKILL.md` file of instructions that Claude uses when relevant or that a person invokes with `/skill-name`. An enterprise skill is placed inside the managed settings directory, at this relative path:

```text
.claude/skills/<skill-name>/SKILL.md
```

For this case the administrator would use `.claude/skills/incident-steps/SKILL.md` within that directory. The skill then loads for all users on each machine where the organization deploys it, and developers can type `/incident-steps`. The reach follows the deployment, so the administrator needs to cover every machine that the developers work on.